**A plant manager's questions about `ncr-writeup`**

These answers describe the `ncr-writeup` skill in the Claude for Manufacturing plugin, which writes nonconformance reports (NCRs) and maintains a list of them called the Quality Register.

*Is the open count every open NCR we have?*
No. The banner says "Tracks NCRs run through this plugin since [date]. Not your full quality library," precisely because a manager would otherwise read the count as complete. The register refers to each NCR without containing the document. It is neither a system of record nor a gate, and none of it goes to a customer.

*Why did my Quality page show one NCR and no count?*
That is the fallback, marked by "The Quality Register was not updated: [reason]." The page could not read the other rows, so it shows the current NCR alone, says so, and omits a count it could not compute. The row remains in the reply's summary table, marked not stored.

*Could a customer be notified without our review?*
The skill forbids it. The escape notification is drafted automatically to save time, but a person sees and sends it. The ERP and the quality system receive no write-back, and the quality owner files the NCR.

*Can I get a short version?*
The **Report depth** line in the `## Plant context` block takes `summary-first` or `full`, and an absent line means `full`. Choosing `summary-first` places what was found, what it affects and what happens next above the complete document, with no required field dropped.

*Why isn't the NCR in the house style?*
It uses the controlled template, yours or your customer's, captured during `onboarding`. An NCR has a contractual shape, and restyling "would make it wrong, not nicer."